**Q: We have two deploy scripts that can both modify the same Claude Managed Agents agent. I assumed it's last write wins and one will clobber the other. Do I need my own lock?**

Managed Agents has a check for this case. When you call `client.beta.agents.update` in the Python SDK, pass the agent's current `version` to confirm that you are updating from a known state. If another process updated the agent concurrently, your update is rejected, and the other change is not silently overwritten.

```python
retrieved = client.beta.agents.retrieve(agent.id)
updated = client.beta.agents.update(
    agent.id,
    version=retrieved.version,
    system="You navigate GitHub repositories. Be terse.",
)
```

Each update produces a new version, so a script holding an outdated version number gets a rejection.